`journal-entry-prep` and `reconciliation` are two skills in Anthropic's Finance & Accounting plugin. The `journal-entry-prep` skill covers best practices for preparing journal entries, standard accrual types, supporting documentation requirements and review workflows. The `reconciliation` skill covers methodology for three kinds of reconciliation, namely general ledger (GL) to subledger, bank and intercompany, along with the categorization and aging of reconciling items.